Twelve new inspectors join a state labor department next month, and Rosa, who owns the department's Claude for government organization, needs to know whether there is room for them and who can make more.

The **Seats** section of the **Billing** page in the organization admin portal shows the seats allocated to her organization. Who can change them depends on who manages the billing account, the funding pool that pays for one or more organizations in the tenant. In Rosa's case the tenant administrators manage the account, so she must ask a tenant administrator to change the allocation. If her own organization managed the account, a Primary Owner would see the account's seat pool in the Seats section and could change the number for each tier there.